**Q: I have a signed compaction block back from the Claude API. My plan is to append it after the original messages on my next request. Is that right?**

That gets both the position and the contents wrong. With on-demand compaction on the Claude API, the signed compaction block goes first on later requests, and it replaces the messages it summarizes. You leave those original messages out rather than sending them alongside the block.

The block is what the API returns when your application sends the top-level `compaction` parameter, and it summarizes the messages you sent. On-demand compaction was announced on September 14, 2026 in beta on select models, with the `compact-2026-09-04` header.